Before term starts, a university systems administrator has to adjust Zoom settings for the teaching staff, and she would like an internal tool to do it. Which permission lets an app change people's settings and not merely look at their profiles?

The scopes reference in the partner-built Zoom plugin for Claude, kept in the anthropics/knowledge-work-plugins repository, lists the OAuth scopes (permissions requested during authorization) for the user resource. `user:read` views a user profile, `user:write` updates user settings, and `user:master` gives full user access. Without a suffix, these apply to the current user only.

The admin versions are `user:read:admin`, `user:write:admin` and `user:master:admin`, and they apply to all users in the account. Because her tool updates settings for other people, `user:write:admin` is the match.